Learners who want to check their work on Anthropic's prompting course for Amazon Bedrock can consult a spreadsheet of solutions on Google Sheets. One detail differs from what a Bedrock user might expect: the spreadsheet is arranged around 1P API requests. The solutions themselves do not change, according to Anthropic's README, so the same answer key serves the Prompt Engineering Interactive Tutorial - Bedrock Edition in the anthropics/courses repository.